**Scheduled task for /counsel-spend-review in Claude Cowork**

A scheduled task runs `/counsel-spend-review`, a user-made outside counsel review skill, monthly across every panel firm. The user either opens Scheduled in the sidebar or asks Claude to set it up, for example:

```
Set up a scheduled task for the 1st of each month at 8am: run /counsel-spend-review for every firm on the panel and write the variance table and talking points to a subfolder named for the firm.
```

If the task uses a folder on the user's computer, that computer must be on and awake with the Claude desktop app open.